# Code review: conditions in a Claude Tag AWS trust policy

A change request proposes this `Condition` block for an IAM role that Claude Tag will sign in to with an identity token:

```json
"Condition": {
  "StringEquals": {
    "identity.anthropic.com/agents:sub": "wimse://identity.anthropic.com/org/org_01Hx7rQkPzT9sN3mVbJw2eYd/agent/*"
  }
}
```

**Comment 1: wrong operator.** `StringEquals` on the organization's Subject prefix never matches. Move the prefix condition under `StringLike`. The `*` may stand only for the trailing agent ID; never move it ahead of `/agent/`. This condition alone restricts the role to our organization, since every organization's tokens carry the same issuer and audience.

**Comment 2: missing audience condition.** The policy must keep both conditions. Here is the corrected statement, for a policy with Version `2012-10-17`:

```json
{
  "Effect": "Allow",
  "Principal": {
    "Federated": "arn:aws:iam::123456789012:oidc-provider/identity.anthropic.com/agents"
  },
  "Action": "sts:AssumeRoleWithWebIdentity",
  "Condition": {
    "StringEquals": {
      "identity.anthropic.com/agents:aud": "sts.amazonaws.com"
    },
    "StringLike": {
      "identity.anthropic.com/agents:sub": "wimse://identity.anthropic.com/org/org_01Hx7rQkPzT9sN3mVbJw2eYd/agent/*"
    }
  }
}
```

**Comment 3: consider pinning.** The prefix match is the minimum and admits every agent in the organization, an agent being Claude's identity in one Slack channel. If only certain channels need this role, the strongest form is `StringEquals` on `identity.anthropic.com/agents:sub` with one full subject or a JSON array of them. Copy a subject from the channel's **Advanced** tab, or, when none is shown there, read it from CloudTrail after a first sign-in under the prefix condition. Check that each one starts with our Subject prefix before adding it.

**Comment 4: shared channels.** Pinning to a public channel that is shared inside our Enterprise Grid is broader than it looks. Other sessions can use that channel's agent ID, for example sessions in other public channels shared the same way, and the pinned rule accepts tokens from all of them.